**Which model IDs can I put on a Claude Managed Agents agent? Only the newest ones?**

Claude Managed Agents (beta) accepts 4.x models as well as newer ones. The supported IDs, grouped by family:

- Fable: `claude-fable-5-2`, `claude-fable-5-1`, `claude-fable-5`
- Mythos: `claude-mythos-5-2`, `claude-mythos-5-1`, `claude-mythos-5`, `claude-mythos-preview`
- Opus: `claude-opus-5-6`, `claude-opus-5-5`, `claude-opus-5`, `claude-opus-4-8`, `claude-opus-4-7`, `claude-opus-4-6`, `claude-opus-4-5-20251101`
- Sonnet: `claude-sonnet-5-6`, `claude-sonnet-5-5`, `claude-sonnet-5`, `claude-sonnet-4-6`
- Haiku: `claude-haiku-5-5`, `claude-haiku-4-5-20251001`

Two of the twenty carry a date suffix, `claude-opus-4-5-20251101` and `claude-haiku-4-5-20251001`, so copy those in full. The ID goes in the `model` field of the agent definition, for example `model="claude-opus-5-6"` in a Python call to `client.beta.agents.create()`.